A manufacturing engineer pulls an old work order for a repeat part and finds a single hours total. Nothing says how much went to getting the machine ready and how much to cutting parts, and the customer wants prices at three quantities.

The quote-build skill in Anthropic's Claude for Manufacturing plugin will not guess the division. It keeps setup and run hours separate at every quantity break and at every rung of its hours ladder, the ranking of evidence that runs from a current routing through closed-job actuals and geometry-derived hours to first principles.

Where a record gives only a lumped total, Claude is told to say that the split is unknown and never to re-amortize that total. For the break arithmetic it uses the highest rung that does carry a split. The separation matters because setup is the same cost across more units at each break.